**Checks that come first in the `supplier-quote-request` skill**

`supplier-quote-request` is a skill in Anthropic's Claude for Manufacturing plugin. It builds the RFQ package, the request a plant sends when it asks suppliers to quote a part. Before much is assembled, the skill establishes why sourcing has started and whether the technical documents can be used.

A sourcing event begins in one of two ways. Someone asks directly for a part to be sourced, or an approved supplier-caused nonconformance flag arrives from Chain 5, the flow that gates such a determination on a human owner. A flag brings its evidence with it, including `evidence_against` and the competing candidates. The skill carries all of this forward so that nobody treats an exploratory search as a response to an established supplier failure.

Step 2 has Claude pull the drawing and specification and verify the revision against the item master in the plant's ERP system. The revision is read from the drawing's title block, not from the filename. A mismatch is "a hard stop, not a warning." Claude reports both revisions with their sources and does not resolve the conflict, because it is a controlled-document question with an owner.

A second stop concerns restricted technical data, meaning ITAR or export-controlled material. This gate blocks before the package is assembled rather than before it is sent. Both stops are described in the skill's `reference/hard-stops.md`.

The concern with revisions extends to Step 4, where the quality clause list is attached at its current revision; the skill holds that revision matters as much there as on the drawing. The list covers certifications, material certs, first article inspection, PPAP submission level, certificate of conformance, right of access, change notification, retention and lot traceability. Where clauses vary by customer program on the same part, Claude surfaces the variation and never merges the sets.